Only one untested option remains on the list for a bridge-inspection report analyzer: a mid-tier Claude model at high effort. A higher tier at medium effort already passes the eval, and the developer feels obliged to finish the list.

A model × effort cost walk on the Claude API skips that run if its projected cost sits above the incumbent, the cheapest passing configuration so far. A pricier cell cannot win a cost search whatever it scores. One real program on a frontier-hard eval did run the mid tier's high-effort cell and paid real money only to learn that it cost more than the incumbent.

The projection should multiply the tier's token prices by a measured token profile matched to the candidate's effort, never rest on priors alone. Pruning is a deferral, so the developer re-admits the cell if projections recalibrate.